A marketing technology firm lets staff switch on plugins in claude.ai. Its administrator notices that the same plugins get downloaded into developers' Claude Code terminal sessions, and he wants that to stop while the feature stays on for the organization.

He has two routes. Turning off the organization's **Plugins and skills** setting on claude.ai makes Claude Code stop syncing both skills and plugins, and on v2.1.273 or later Claude Code also removes those already synced. That route is broader than he wants.

The narrower route keeps the claude.ai setting on and sets one key to `false` in Claude Code managed settings:

```json
{
  "syncClaudeAiPlugins": false
}
```

Terminal sessions then stop downloading the plugins that developers enable on claude.ai. The matching key for skills is `syncClaudeAiSkills`, and either one can be set to `false` on its own.